Mei maintains a shared HTTP client for a game studio's backend. A teammate has asked her to add a call that fetches the inventory of agent memory on Amazon Bedrock, and she needs to know which Anthropic-specific headers belong in the wrapper.

The call is List Memory Stores (Amazon Bedrock), `GET /anthropic/v1/memory_stores`, a beta endpoint of the Claude API that lists memory stores (Managed Agents resources that attach to sessions). It accepts two Anthropic headers, and both are optional. `anthropic-version` is a string. `anthropic-beta` is an array of `AnthropicBeta` values. Anthropic's example request sets them like this:

```bash
-H 'anthropic-version: 2026-10-21' \
-H 'anthropic-beta: managed-agents-2026-04-01'
```

Mei can copy those two values into her wrapper and model the beta header as a list rather than a single string. Authentication in that example is separate: it uses AWS SigV4 signing and an `x-amz-security-token` header.